Collect, verify, then read: that is the order for getting a full Claude message from a stream in PHP with Anthropic's SDK. Collecting means passing each event to `$accumulator->accumulate($event)` while looping over the stream. Verifying means testing `$accumulator->isComplete()` and throwing an exception if it is false, which catches a stream that stopped early. Reading means calling `$accumulator->message()` for the assembled result. The `$accumulator` object behind all three calls is an `Anthropic\Lib\Streaming\MessageAccumulator`, created beforehand by a static factory such as `MessageAccumulator::forMessages()` for a `$client->messages` stream.